**How much can Claude see through the Gmail connector? I have more than one Google account.**

Claude accesses data only from the Google account you connected, so your other accounts aren't included. You authenticate directly with that Google account when you set up the connector.

Two more rules narrow the access. Claude retrieves the minimum information needed to answer your question, and your existing Gmail permissions apply, which means Claude can search only the email that you yourself can access.